**A custom search tool next to the agent toolset**

An agent (a beta Claude API resource) may need both `agent_toolset_20260401` and a tool you define, with a `name`, a `description` and an `input_schema` that accepts a `query` string. On the `ant` command line, each gets its own flag:

```bash
ant beta:agents create --name "Research Agent" --model '{id: claude-opus-5-6}' \
  --tool '{type: custom, name: search_docs, description: Search the documentation, input_schema: {type: object, properties: {query: {type: string}}}}' \
  --tool '{type: agent_toolset_20260401}'
```

Array-building options like this are called repeatable flags. `--tool` is one and `--event` is another, each contributing a single element per use.